The owner of a board-game café chain asks for a form where staff tick which repositories Claude may edit and which it may only view. The developer wants to catch conflicting choices before submitting.

The form feeds Update Bundle Repositories in the Claude Tag API (beta, Claude Enterprise organizations only), where a single refused entry means nothing is stored. A Bundle has a write access list and a read-only list, and these overlaps are refused:

- `owner/*` together with a repository of that owner in the write access list
- a read-only entry that the write access list covers in the same request
- when only one list is sent, an added entry covering a repository the Bundle holds in the other list

The third rule means a move needs both lists. This body shifts `acme/menu` to read-only:

```json
{"repositories": ["acme/bookings"], "read_only_repositories": ["acme/menu"]}
```